# Sequence of Events: From Audio File to Zoom Session

This timeline traces the "Send Raw Audio" example for the Zoom Video SDK on Windows, part of the Zoom plugin in the anthropics/knowledge-work-plugins repository. The example injects custom sound through a virtual microphone class named `VirtualMic`.

**Before the program runs.** If recorded audio will be played, it is converted to raw PCM (uncompressed samples). The identical command handles an MP3 once `input.mp3` replaces `input.wav`.

```cmd
ffmpeg -i input.wav -f s16le -ar 32000 -ac 1 output.pcm
```

**First, the helper.** The program runs `IZoomVideoSDKAudioHelper* audioHelper = sdk->getAudioHelper()`. A null result ends the registration function immediately.

**Second, the microphone.** A new `VirtualMic` is constructed.

**Third, registration.** The object becomes the audio source, and the returned code is checked:

```cpp
ZoomVideoSDKErrors err = audioHelper->setExternalAudioSource(virtualMic);
if (err != ZoomVideoSDKErrors_Success) {
    std::cout << "setExternalAudioSource failed: " << err << std::endl;
    return;
}
```

On failure, the timeline stops here with a printed error and no audio started.

**Fourth, the start.** After a successful registration comes `audioHelper->startAudio()`. It cannot be skipped: it triggers `onMicStartSend` on the virtual mic, and the example traces the no-audio problem to leaving it out.

**While sending.** Audio flows through `IZoomVideoSDKAudioSender::send()`, declared as `ZoomVideoSDKErrors send(char* data, unsigned int length, int sampleRate)`. The caller supplies the PCM buffer as `data`, its byte count as `length`, and 32000 as `sampleRate`, the only rate that the method accepts.